Claude Mythos 5.2, Claude Mythos 5.1, Claude Opus 5.5, and Claude Sonnet 5.5 are the starting points of the model coverage that Anthropic grants to verified security professionals. A team does not need a particular tier to reach any of the Mythos, Opus, or Sonnet families, because each tier includes all three. These tiers (Defense, Red Team, and Specialized Access) make up the Cyber Verification Program, known as CVP.